Stack planning is a feature of Robin (Workplace), the integration between Claude and the Robin workplace platform, and it is meant for workplace teams with Robin's planning permissions. It shows how a building's desks divide across floors and departments. Teams can save stack plans with alternative options and compare proposed allocations against floor capacity. A visual stack-plan panel is included.